Anthropic support, at https://support.claude.com, is one of two contacts for an organization that can't turn off the Compliance API; its Anthropic account team is the other. Normally the **Compliance API** toggle from setup handles shutoff. It isn't always usable, though: a Claude Console organization with Enterprise Frontier Safeguards, for instance, can't turn the API off itself, because Safety Cases and Access Transparency need it.